# What passes between Claude Desktop and a status line program

In Claude Desktop on third-party (3P), the status line is a line of an organization's own text above the message box in the Claude and Code tabs. The text comes from a program that the administrator has installed on the user's device. The exchange between app and program has three parts: the launch, the input, and the output.

**Launch.** Claude Desktop starts the program with no arguments and no window, under the account of the user who runs the app. The program has 10 seconds. When they run out, Claude Desktop stops it together with anything it started.

**Input.** One line of JSON arrives on standard input. It carries the session ID, the model, and the session cost:

```json
{"session_id":"local_1f0c2a9e-7b3d-4c58-9a16-5e2d8b40c7f3","model":{"id":"claude-sonnet-5","display_name":"Claude Sonnet 5"},"cost":{"total_cost_usd":1.24}}
```

The shape isn't fixed. A field that has no value is omitted, so `model` or `cost` may be absent, and later versions of the app can add fields. A sound program copes with the absent fields and skips the ones it has no use for. It also never assembles a file path from these values.

**Output.** Claude Desktop reads standard output as UTF-8 and displays the first line that isn't empty, up to 200 characters. A program that prints two lines of text gets only the first one shown. Markup and links aren't rendered and appear as plain text. When the line is wider than the message box, it ends in "…", and the user hovers over it to read all of it.